**Q: We're building a tool that reads, adds, edits and removes settings on Zoom Phone common areas. What is the full set of granular scopes for that?**

Four scopes cover those four operations, according to the granular OAuth scopes reference in the partner-built Zoom plugin for Claude (anthropics/knowledge-work-plugins). Each is listed with an `:admin` and a `:master` suffix. The `:admin` forms, in the order read, add, update and delete, are:

```
phone:read:list_common_area_settings:admin
phone:write:common_area_setting:admin
phone:update:common_area_setting:admin
phone:delete:common_area_setting:admin
```

They correspond to "Get common area settings", "Add common area setting", "Update common area setting" and "Delete common area setting". Watch the spelling of the read scope, which is plural and carries a `list_` prefix, while the other three use the singular `common_area_setting`.